Diagnosing a turn that failed on an API error in the Python Agent SDK takes more than one field, since the error string in `result` may be empty. Collect the cause from `terminal_reason` and the HTTP status, if the API sent one, from `api_error_status`, and look at the earlier `AssistantMessage` content for detail. This failure shows up as a `ResultMessage` whose `subtype` is `"success"`, whose `is_error` is `True`, and whose `stop_reason` is neither `"refusal"` nor `"tool_deferred_unavailable"`.

```python
def log_turn_error(message):  # message is a ResultMessage
    other = message.stop_reason not in ("refusal", "tool_deferred_unavailable")
    if message.subtype == "success" and message.is_error and other:
        print(message.terminal_reason, message.api_error_status, message.result)
```